Jonas maintains an agent for a property manager that works through apartment maintenance requests in order. Each request is finished before the next begins, yet by the fortieth one the agent is still carrying every earlier lookup.

Automatic context compaction in the Anthropic Python SDK (0.74.1 or later) suits this pattern when paired with a low threshold. Compaction means that `tool_runner` replaces the conversation history with a summary after a set token count. The Claude Cookbook of November 24, 2025 recommends 5k-20k tokens for iterative tasks with clear boundaries and calls that range best for sequential entity processing. It compacts more often and keeps context accumulation minimal.

```python
compaction_control={
    "enabled": True,
    "context_token_threshold": 15000,
}
```

Jonas should avoid going so low that the summary itself triggers another compaction. For Opus 4.6, server-side compaction is recommended over this SDK-based method.